A data engineer has a shell alias that always puts her favorite option right after the word `claude`. She uses the alias to start Remote Control, so the line that runs has the shape `claude <flag> remote-control`. Claude Code answers with a message that names her option:

```
`<flag>` before `remote-control` is not carried over to the sessions Remote Control starts
```

Position is the point of this message. The flag it names sits ahead of `remote-control` on the command line, and it does not reach the sessions that Remote Control starts. She had assumed that those sessions would inherit the option, and the message tells her that they won't. She stops using the alias for Remote Control and no longer counts on that leading flag to affect its sessions.